**/people-report in Claude Cowork**

`/people-report` is one of the skills included in the Human Resources plugin for Claude Cowork, a plugin for people operations. It generates four kinds of report: headcount, attrition, diversity and org health. The same plugin contains `/performance-review`, which has a different job: structuring an individual's performance review with a self-assessment, a manager template and calibration prep.